Downloads of artifact content in the Claude API's Compliance API are addressed by version: the request points at one specific artifact version, and the response contains that version's full text. The caller makes the selection with a string placed in the URL between `/v1/compliance/apps/artifacts/` and `/content`. That string is the `artifact_version_id` path parameter, the only path parameter that the Download artifact content endpoint accepts.